**Code review question: a teammate's patch attaches the resumption beta header to the first request and the retry, then drops it. Approve or reject?**

Reject it. Resumable Messages is a beta feature of the Claude API, and its beta header is `resumption-2026-10-08`. When Claude refuses a turn and another model takes it over, the `assistant` message gains a `fallback` block, and the header has to stay on the later requests as well. That includes the user's next ordinary message, which the patch would send without it. Ask your teammate to keep `resumption-2026-10-08` on the requests that follow the fallback. While reviewing, also check that those requests send every complete content block back exactly as the API returned it.